**Say I want a rule like "Finance users on the web app." Does the Inference hooks prompt body give me both halves?**

It does, in two objects of the prompt frame that your AI security server receives (Claude Enterprise only). `actor` is the principal, and `source` is the origin:

```json
"actor": {
  "type": "user",
  "id": "user_01AbCdEfGhIjKlMnOpQrStUv",
  "email_address": "alice@example.com",
  "groups": [{ "name": "Finance" }]
},
"source": { "application": "claude-ai", "client": "web" }
```

`application` names the Claude product, and `client` names the kind of app. The actor's `id` is stable across requests from the same account. `id`, `email_address`, and `groups` can each be null. Null or absent `groups` means that the groups aren't known, not that there are none, so give that case a default policy.